About half positive and half negative was the user feedback that one presentation company recorded on advanced AI tasks, such as converting a long document into a presentation. Simple requests like one-line English prompts were handled well by the same large language models, which were the company's initial choices before it tried Claude. The team had looked into the data because AI generation had become a primary driver of growth. Jon Noronha graded the 50/50 result "an F" and said his company, Gamma, was "on the lookout for ways to improve."